**Onboarding note: where our Python service attaches middleware**

Welcome to the team. Our service calls Claude through the Anthropic Python SDK, and you will see middleware (functions that wrap each HTTP request and response) attached in two different places.

The shared client gets its middleware when it is built. The constructor's `middleware` parameter expects a list, even for one function:

```python
client = Anthropic(middleware=[logging_middleware])
```

A single endpoint of ours also needs timing data. We do not build a second client for it. We call `with_middleware()` at the call site:

```python
message = client.with_middleware(timing_middleware).messages.create(
    model="claude-opus-5-6",
    max_tokens=1024,
    messages=[{"role": "user", "content": "Hello, Claude"}],
)
```

That request runs `logging_middleware` and `timing_middleware`. Every other request made with `client` runs only `logging_middleware`, because `client` itself was not modified.

Three details are worth remembering when you edit this code:

1. `with_middleware()` returns a copy of the client. The copy and the original use the same HTTP client, so do not close the copy.
2. The argument styles differ. The constructor wants `middleware=[first, second]`, whereas `with_middleware(first, second)` wants each function as its own argument.
3. In the copy, the client's middleware comes first and the added middleware comes last. In the call above, logging therefore wraps timing.